A consultancy's tech lead, Hiro, wants to retire the team-written Claude Code skills that nobody uses. His usage chart is no help: one huge bar labeled `custom_skill` stands in for all of them, and the column showing which add-on supplied a skill is mostly empty.

The chart reads `claude_code.skill_activated`, the OpenTelemetry event logged when a skill is invoked. For user-defined skills and skills from third-party plugins, Claude Code puts the placeholder `"custom_skill"` in `skill.name`. For a skill that a plugin provides, the owning plugin's `plugin.name` and `marketplace.name` appear only if the plugin comes from an official marketplace or detailed logging is on.

One variable lifts both limits:

```bash
export OTEL_LOG_TOOL_DETAILS=1
```

With it set where Claude Code runs, activation events carry real skill names, plus the plugin and marketplace names for plugin-provided skills.